**How to score entity extraction in a Claude-built knowledge graph**

The Claude Cookbook knowledge graph guide is a Python notebook in which `claude-haiku-5-5` extracts entities and `claude-sonnet-5-5` resolves name variants into canonical names. It measures quality as precision and recall against a gold set, meaning a hand-labeled list of correct answers.

1. Load the two data files. `data/sample_triples.json` is the small gold set and covers two of the articles. `data/alias_map.json` normalizes surface-form variants to gold names, so that "the Moon" and "Moon" count as the same hit.

2. Normalize every name through the alias map, which is loaded as `ALIASES`:

```python
def norm(name: str) -> str:
    lower = name.lower().strip()
    return ALIASES.get(lower, lower)
```

3. For each gold article, named by `doc_title`, build two sets from `raw_entities`, the extractor's output. One uses the names as extracted. The other first passes them through `alias_to_canonical`, the mapping produced by entity resolution.

```python
raw = {norm(e["name"]) for e in raw_entities if e["source_doc"] == doc_title}
resolved = {
    norm(alias_to_canonical.get(e["name"], e["name"]))
    for e in raw_entities
    if e["source_doc"] == doc_title
}
```

4. Score both sets against the gold names and compare them. Resolved recall climbs when the resolver chooses a canonical form that the alias map knows or that equals the gold name verbatim.

5. Inspect any drop. A long canonical form missing from the alias map, for example "Neil Alden Armstrong", can turn an earlier match into a miss. That comes from the scoring and is not a resolver bug, so add the unrecognized form to `alias_map.json`.

These steps score entities, and relations are not part of them.